**Q: I wrote two resource files and want only those synced. How do I stop Anthropic's `ant apply` from grabbing more?**

List the files by name. `ant apply`, the `ant` CLI command that syncs Claude Managed Agents resource files with the API, handles a directory very differently from a file: it searches every level below it and applies whatever looks like a resource. In a cloned repo, that can include files you have never opened. Reserve `.` or a directory for the case where the whole tree is meant to be applied.

```sh
ant apply --dry-run -v agents/summarizer.md environments/cloud.yaml
ant apply agents/summarizer.md environments/cloud.yaml
```

Even with named files, the plan includes what they reference and what `claude-lock.json` (the record of applied resource IDs) already tracks, so read the dry run.